A shop that counts its inventory on a clipboard and exports its sales as a CSV can still get a full reorder plan. Those two inputs produce the same velocity figures, stockout dates, reorder quantities, purchase order and vendor email as any other route, with the bookkeeping entry delivered as an import file. This is the fallback path of the restock skill, part of Anthropic's Small Business plugin in the anthropics/knowledge-work-plugins repository on GitHub (`small-business/skills/restock`), which calls clipboard counts legitimate data and the CSV route fully supported.